Writing about himself is the part that has stopped a self-employed plumber from getting a website. He knows his trade, but a blank page asking for a headline and a description leaves him stuck, and he has little time between jobs.

With Instant Website by WeInc, a plugin in the Claude marketplace, he does not have to draft the text. He tells Claude what his business does, and Claude writes the site's words from what he said. According to WeInc's listing, the site is made in about a second. The description he gives matters, because WeInc says the page shows only what the user told Claude. If he wants his services or hours to appear, he needs to mention them.